**Windows home-folder `rm` check**

The home-folder `rm` check for Windows arrived in Claude Code 2.1.348 on December 15, 2026. It refused an `rm` of the user's home folder when that `rm` was typed directly in a Git Bash command. Its reach stopped there: the check did not catch the same deletion when it was inside a script, wrapped in `bash -c`, or issued in PowerShell.